**In Anthropic's car insurance chatbot example, does Claude just work out the quote itself and print a number?**

No. The design in the Claude Platform customer support guide relies on tool use, where Claude asks to call an external tool, in this case a quote generation API.

Once the customer shows interest in a quote, Claude asks questions to establish eligibility and determine the appropriate quote, adjusting them to the answers it gets. It then sends a request to use the quote generation API tool, including the necessary information collected from the customer. When the tool's response comes back, Claude synthesizes that information into a natural reply and presents the provided quote to the customer.